**Q: I expected a remote session transcript from Anthropic's Compliance API to be a complete copy, thinking and images included. Is it?**

A: It leaves some things out. A remote session is a Cowork session that runs in an Anthropic-managed cloud environment, and its transcript comes from this call:

```
GET /v1/compliance/apps/sessions/remote/{claude_remote_session_id}/messages
```

The response holds user prompts, assistant responses, and tool calls and results. Thinking blocks and images are not included. Some notes for the assistant that Claude's apps add to a user's message, without showing them to the user, are also withheld. In that case the `text` block is returned empty and marked `added_as_context: true`. Other added text is returned in full.